**For an automatic retry after Claude rejects an oversized image, should I compute a new size or trust the one in the message?**

*My requests can name more than one model.*

Trust the message. When an image marked `"oversized_image": "error"` (in its block's `transformations` field) would be resized, the Messages API checks it against the limits of every model the request names. The reported target is therefore the largest size, at your image's aspect ratio, that all of those models accept. If the 400 says to scale to at most 1456x819, rescale to 1456×819 and resend.

The other way out is to let Claude resize that image by changing its setting:

```json
"transformations": { "oversized_image": "downsize" }
```

That retry gives up the one-to-one coordinate mapping, because returned coordinates refer to the resized image.